**On our office network, both voice dictation and the Cloud tab are broken in the Claude Code extension for VS Code. Could one thing cause both?**

It could: a proxy that inspects TLS traffic. Behind such a proxy, voice dictation and the **Cloud** tab of the Claude Code VS Code extension can fail until Claude Code trusts the proxy's certificate. For evidence, run **Claude Code: Show Logs** from the Command Palette, where the extension log can contain `an authority that Claude Code does not trust`. With extension version 2.1.307 or later, the remedy is to get the proxy's root CA certificate as a PEM file and set `NODE_EXTRA_CA_CERTS` to its full path in the `env` block of `~/.claude/settings.json`.